**Detection versus enforcement around the eval runner**

Noticing that eval code has changed and setting a boundary are separate jobs when a Claude app is hill-climbed. The boundary comes from the session allowlist for the runner command. Noticing comes from a gate that digests a list of files (grader, runner script and whatever else the eval command executes) and keeps the runner from starting once any of them has been modified since the user last passed `--approve-harness`. In `/claude-api hillclimb`, that list of repo-relative paths is stored in `_state.json.harness_paths`.